Every Model Context Protocol (MCP) group is headed by at least one person, and it may have several. The title of that role depends on the type of group. A person heading a Working Group is a Lead, while a person holding the equivalent position in an Interest Group is called a Facilitator. Both terms come from the leadership rules of SEP-2149, "MCP Group Governance and Charter Template", created 2025-01-15 and preserved at Final status as a historical record.